A rule that reads one argument of one named tool stops matching when the tool's name or argument fields change. That can happen with Inference hooks, the Claude Enterprise feature that sends Claude's tool calls to an organization's AI security server for an allow or deny verdict. A tool's labels and argument fields aren't guaranteed by the protocol: they can vary between Claude products, between conversations, and over time. Sensitive-content checks survive this variation when they cover the complete `input` of every `tool_use` block, whatever its `tool_name` or `tool_info` says.